If an SDK has been ignoring an option and a change makes it reject that option, the change is breaking, and the option has to be deprecated before it is rejected. That condition qualifies a broader rule for client libraries: when a caller passes two options that conflict, the result is an error rather than a warning. Both the rule and its condition come from `CLAUDE.md`, the guide for contributors to Anthropic's anthropic-sdk-typescript repository.